Ravi's web service runs on asyncio and already talks to Claude through `AsyncAnthropic`. He is adding desktop control for customers' virtual machines, and his remote-desktop client has only awaitable methods. His first idea was to push those calls into threads so they would fit ordinary blocking methods.

The beta computer toolset in the Anthropic Python SDK has an async base class for this case. For `AsyncAnthropic`, he subclasses `BetaAsyncAbstractComputerToolset20260801` in place of `BetaAbstractComputerToolset20260801`. Its tools and its `close` are `async def`, so each one can await his client, held in `self.backend` in this excerpt.

```py
class MyAsyncDesktop(BetaAsyncAbstractComputerToolset20260801):
    async def screenshot(self, context: BetaToolsetCallContext, input: BetaComputerScreenshotInput) -> BetaScreenshotResult:
        return BetaScreenshotResult(data=await self.backend.png_base64())

    async def close(self) -> None:
        await super().close()
        await self.backend.close()
```